**Q: I'm nervous about granting `DeregisterAccountExternalStorage` for Claude Platform on AWS. Doesn't that let someone delete our S3 bucket?**

It doesn't. `DeregisterAccountExternalStorage` is the `aws-external-anthropic` IAM action for deleting a storage destination, which is what you create when you connect a bucket for Enterprise Frontier Safeguards (EFS, in beta). Deleting the destination leaves your Amazon S3 bucket in place.

There's also a limit on when the deletion is possible. Once a workspace uses your bucket, the bucket is tied to that organization and its storage destination can't be deleted. In a policy of your own for EFS setup, allow this action on `Resource: "*"` along with the other storage actions.